**"Run in background" in Claude Code for VS Code**

"Run in background" is an option on a running command or sub-agent in Claude Code's VS Code integration. Choosing it moves that command or sub-agent to the background so you can keep working. Version 2.1.287 added it on October 1, 2026. The same release put the output of background shells and Monitors on their cards in the VS Code agent map.